**Our Claude deployment is on Microsoft Foundry, hosted on Azure. Someone suggested Claude Fable 5.2 for preserved thinking. Will that work for us?**

That model isn't among the ones with preserved thinking on the Azure hosting. Preserved thinking determines whether Claude can use thinking blocks that you return from earlier turns. On Microsoft Foundry (hosted on Azure), it's available in the Messages API for four models: Claude Opus 5.5, Claude Sonnet 5.6, Claude Sonnet 5.5, and Claude Haiku 5.5.

The suggestion fits Microsoft Foundry (hosted on Anthropic), where nine models have it. That hosting covers the same four and adds Claude Fable 5.2, Claude Mythos 5.2, Claude Fable 5.1, Claude Mythos 5.1, and Claude Opus 5.6.